The saas-msa-review skill in Anthropic's claude-for-legal repository describes several SaaS terms as jurisdiction-sensitive: auto-renewal notice requirements, price-escalation caps, data-portability mandates and subprocessor rules. According to the skill, the rules in California, New York and the EU diverge materially. It adds that some states have auto-renewal statutes that override private contract terms.